`POST /exports` exports a Canva design, according to the API reference in the canva-creator skill of Anthropic's small-business plugin. The request names the design and gives a `format` object:

```
POST /exports
{
  "design_id": "<design_id>",
  "format": {
    "type": "png",
    "export_quality": "regular",
    "pages": [1]
  }
}
```

The caller polls `GET /exports/{job_id}` until `status == "success"`. The response then includes `urls[]`, and the skill uses `urls[0]` as both the preview link and the HubSpot attachment URL.